# Issuers, subjects and audiences in AWS federation to the Claude API

Workload Identity Federation rests on a signed JSON Web Token (JWT). Three claims explain most of the configuration: `iss` names the signer, `sub` names the caller, and `aud` names the intended recipient.

**The issuer** differs between the two AWS paths. With STS `GetWebIdentityToken`, it is a URL specific to the AWS account, and the `issuer_url` registered with Anthropic must equal it exactly. A mismatch in `iss` is the AWS-side fault most often behind a failed STS exchange. A pod on EKS can bypass STS and let the Anthropic SDK read a Kubernetes-projected token from disk, as in federation with Kubernetes. That route saves two AWS configuration steps and is limited to pods. Its issuer is unique to the cluster, and this command returns the URL to register:

```bash
aws eks describe-cluster \
  --name <cluster-name> \
  --query "cluster.identity.oidc.issuer" \
  --output text
```

**The subject** of a projected token is `system:serviceaccount:<namespace>:<service-account-name>`, as these claims show:

```json
{
  "iss": "https://oidc.eks.us-west-2.amazonaws.com/id/6FA42E7BFDE8549CB...",
  "sub": "system:serviceaccount:inference:inference-worker",
  "aud": ["https://api.anthropic.com"],
  "kubernetes.io": {
    "namespace": "inference",
    "serviceaccount": { "name": "inference-worker", "uid": "..." }
  },
  "exp": 1775524120,
  "iat": 1775523520,
  "jti": "..."
}
```

**The audience** separates two tokens that can coexist in one pod. When a service account has the `eks.amazonaws.com/role-arn` annotation, the EKS pod identity webhook projects an IRSA (IAM roles for service accounts) token and publishes its location as `AWS_WEB_IDENTITY_TOKEN_FILE`. That token has `aud: sts.amazonaws.com` and serves AWS role assumption and AWS API calls. Anthropic's exchange uses a separately projected token with `audience: https://api.anthropic.com`, mounted at a dedicated path.